**When I look at a trace from my Ruby app, should the Claude API span be the parent of the SDK span or the other way round? I'm sketching the tree for my team and don't want to draw it upside down.**

The SDK span is the parent. With OpenTelemetry tracing and the Anthropic Ruby SDK there are three layers, provided you call the SDK from inside one of your own spans:

1. Your application's span is the outermost.
2. The SDK span sits within your span.
3. The API span sits within the SDK span.

A span is one unit of work in a trace, and this nesting is what joins the Claude API spans to your application's trace. So draw your span at the top, the SDK span under it, and the API span at the bottom.